**Q: Which part of Claude for Manufacturing onboarding should I be most careful with?**

The time interview, Step 4 of the `onboarding` skill, which the skill itself calls "the highest-risk configuration in the plugin." It begins with the timezone of each data source and whether that source's timestamps are zone-aware (carrying a timezone) or naive (without one). After that it captures the shift pattern, the production-day boundary, cross-midnight attribution (which day gets output from a shift that runs past midnight) and the plant's definition of planned production time. The full procedure, including how to read each result, is in `reference/time-config.md`.